Skills remove repeated instructions from your work with Claude Code. Without one, you might re-describe how pull request feedback should be structured on every review, or remind Claude of your commit message format on every commit. A skill is a markdown file that teaches Claude the task a single time, and from then on Claude applies that knowledge automatically whenever it is relevant.